Omar, a hobbyist building his first example for the Claude Cookbooks, pasted his Claude API key straight into a notebook cell to get it running. The notebook now works, and he is about to commit it as it stands.

The security rules in the contributing guide of the anthropics/claude-cookbooks repository forbid that. Contributors must never commit API keys or secrets, and they should use environment variables for sensitive data. The guide shows the pattern for notebooks:

```python
import os
api_key = os.environ.get("ANTHROPIC_API_KEY")
```

The setup steps also give the key a place to live:

```bash
cp .env.example .env
# Edit .env and add your Claude API key
```

Before committing, Omar deletes the pasted key from the cell and replaces it with the environment variable lookup. The same rule covers any other secret his notebook needs.